**What Windows-MCP is and does**

Windows-MCP is an open-source project for integrating AI agents with the Windows operating system. It acts as an MCP server that bridges large language models (LLMs) and the Windows OS. According to its Claude marketplace listing, this allows agents to perform tasks such as "file navigation, application control, UI interaction, QA testing, and more", where UI refers to the user interface.